In the Claude Enterprise MCP tunnel compromise response, **Check each tunnel** works as a detour. You perform it when a step of the response directs you to it, for example **Archive the tunnel** when an Owner's account could be compromised. Once the certificates and tokens are checked, you pick the response up again at the step that sent you. If a tunnel failed the check earlier, don't put it through the check again.